**`error.type` values and their HTTP statuses**

`error.type` is the inner field of a Claude Managed Agents (beta) error body that names the category of failure. It takes one of nine values, each paired with an HTTP status.

| `error.type` | Status |
|---|---|
| `invalid_request_error` | 400 |
| `authentication_error` | 401 |
| `permission_error` | 403 |
| `not_found_error` | 404 |
| `conflict_error` | 409 |
| `request_too_large` | 413 |
| `rate_limit_error` | 429 |
| `api_error` | 500 |
| `overloaded_error` | 529 |

This inner field is separate from the top-level `type` of the body, which is `"error"`.